# Code Review: Claude Fable 5 Settings Module (Python)

The pull request adds these application constants:

```python
# Fable 5 shuts down on June 9, 2027
BEDROCK_MODEL = "claude-fable-5"
BEDROCK_RUNTIME_MODEL = "anthropic.claude-fable-5"
AWS_PLATFORM_MODEL = "anthropic.claude-fable-5"
# TODO: on classifier refusal, swap to Mythos 5 by hand
```

**The three IDs are mismatched.** Claude Fable 5 is `anthropic.claude-fable-5` on Amazon Bedrock and `global.anthropic.claude-fable-5` on Amazon Bedrock (bedrock-runtime). Claude Platform on AWS takes the bare `claude-fable-5`, the same string used by the Claude API, Microsoft Foundry, and Claude Models on Google Cloud in both its Google managed and Anthropic managed forms.

**The first comment overstates the date.** Claude Fable 5 has the status Active (legacy), and Anthropic's commitment is that retirement happens no sooner than June 9, 2027. The comment should describe an earliest date.

**The TODO has two problems.** Retrying a classifier refusal on another Claude model is what the `fallbacks` parameter is for, so please look at it before writing a manual swap. The proposed target is also restricted. Claude Mythos 5 matches Claude Fable 5 in specifications and pricing, which makes it look interchangeable, yet it is a separate offering for defensive cybersecurity workflows. Access requires that an organization be verified through an Anthropic verification program such as the Cyber Verification Program.

Suggested revision:

```python
# Fable 5: Active (legacy), retirement not sooner than June 9, 2027
BEDROCK_MODEL = "anthropic.claude-fable-5"
BEDROCK_RUNTIME_MODEL = "global.anthropic.claude-fable-5"
AWS_PLATFORM_MODEL = "claude-fable-5"
# TODO: handle classifier refusals with the fallbacks parameter
```